The `content` object of a Zoom chatbot message, in the chatbot example of the Zoom plugin (a partner-built Claude plugin in anthropics/knowledge-work-plugins), has up to two parts. `head` is optional and carries a title in its `text` property. `body` is an array of elements, each marked with a `type`. A plain text message leaves out `head` and uses one element of type `message`:

```javascript
{
  body: [
    { type: 'message', text: sanitizeMessage(text) }
  ]
}
```

Here `sanitizeMessage` is the example's helper that cleans and truncates the text.